An organization that wants staff to have Claude in Docs, Sheets, and Slides without each person installing it can roll it out centrally, either to "Everyone at your organization" or to "Certain groups or organizational units." A super administrator makes that choice after clicking "Admin install" and "Continue" on the Google Workspace Marketplace listing, then checks the data access and terms, ticks the agreement box, and presses "Finish." A file reload puts Claude in each recipient's Extensions menu. This is the organization install of Claude for Google Workspace (beta).